**Architecture meeting notes (illustrative): a Rust gateway for Claude on AWS**

**Context.** The gateway is being written with Anthropic's Rust SDK. Its first consumer uses Claude Opus 4.6 on Amazon Bedrock's `bedrock-runtime` endpoint.

**Item 1: dependencies.** Agreed to enable the SDK's Bedrock feature and add Tokio:

```bash
cargo add anthropic --features bedrock
cargo add tokio --features macros,rt-multi-thread
```

**Item 2: risk of 400 errors.** One attendee noted that the latest Anthropic SDK sends API version `2026-10-21` unless told otherwise, even when the request travels through Bedrock. Claude models numbered 4.6 or lower don't support that version on Bedrock, and a 400 error can result. A proposal to install an older crate was dropped, since the Rust SDK has no release from before `2026-10-21`. Decision: for these models, the client's `anthropic-version` header is set to `bedrock-2023-05-31`.

**Item 3: the other Bedrock endpoint.** Someone asked whether `bedrock-mantle` is another name for the same thing. It is a separate endpoint. For models available on it, the integration is Claude in Amazon Bedrock, which exposes the Messages API at `/anthropic/v1/messages` and streams with SSE (server-sent events). Action: check which of the team's models are available there before planning around it.

**Item 4: feature timing.** The product lead wants new Claude features early. The option that addresses this is Claude Platform on AWS, which is run by Anthropic, billed through AWS Marketplace, and typically offers same-day access to features. The word "typically" was recorded so that nobody reads it as a guarantee. Action: review the migration guide available to existing Bedrock users and report back.